The agent that Kwame built behaves one way on his laptop and another way on a colleague's. He suspects that permission rules and hooks from his personal Claude Code configuration are being picked up.

That matches the default. With default options, a Claude Agent SDK agent loads the same user, project and local settings files as the Claude Code CLI. The option that controls which filesystem settings load is `settingSources` in TypeScript and `setting_sources` in Python. Kwame lists only the source he wants, which here loads the project's shared settings and skips user and local settings:

```typescript
const options = {
  settingSources: ["project" as const],
};
```

The same list also decides which CLAUDE.md files load, so he should check that the agent still gets the ones it needs. Passing `[]` skips all three sources.